`/charges` is one of six commands in the Monta plugin for Claude, which connects Claude to Monta's hosted MCP server for EV charging operations. The command shows recent Monta charging sessions for a period. Along with those sessions, it gives a summary covering three things: energy, revenue and failures.